**Worked example: adding a sneaker to a creator selfie with three references**

The QuickDesign skill, published in the anthropics/claude-plugins-community repository, includes a reference file, `avatar-edit-not-regenerate.md`, on how Claude should prompt the image model `nano-banana-2` for UGC (user-generated content) ads. Suppose a user supplies a selfie (`@Image1`), a side view of a sneaker (`@Image2`) and a top view (`@Image3`). The file gives this prompt for such a case:

```
Edit @Image1: add a beige low-top sneaker matching @Image2 / @Image3 exactly
in her right hand, held at chest level with the side profile facing the lens.
Keep her face, hair, outfit, jewelry, the room, and the lighting unchanged
from @Image1. Replicate the sneaker's stitching pattern, suede toe, and
gum sole pixel-faithfully from @Image2 and @Image3 — do not invent details.
```

Its three sentences do three jobs. The first names the product, ties it to the two product images and says how it is held. The second lists what stays as it is in `@Image1`. The third asks for a pixel-faithful copy of the product's details and forbids invented ones.

Having three references does not change the verb. The skill keeps the edit-style opening, which asks the model to modify the selfie rather than compose a new frame, and this `Edit @Image1: ...` opening is its default for every UGC edit. The product images remain pixel anchors, addressed as `@Image2` and `@Image3`.

Two things are missing from the prompt on purpose. It mentions "the room" without describing it, because the skill says to trust the reference and leave out scene tokens when the segment's setting matches the avatar's. It also has no "photo-realistic", "high-resolution", "professional" or "studio quality". Claude is told to re-read each prompt before submitting and strip those words, which the skill says trigger regeneration.